Partway through moving Claude API code from Python SDK 0.x to 1.x, a developer or coding assistant may find that an upgrade guide and the SDK repository describe a change differently. The tie-break is fixed: the repository's authoritative change list prevails, and the discrepancy gets noted when reporting the work. That list is the `MIGRATION.md` file in the `anthropic` SDK repository.